**Handover note: looking after the tester list**

You're inheriting our Sign in with Claude OAuth app while it's still in testing, the state in which only listed test users can sign in. Sign in with Claude is in beta, so its behavior can change. The list is called **Test users** and is on the app's **Settings** tab in the Claude Console.

We have ten slots and no more, because the list holds up to 10 people. When an eleventh person asks for access, someone has to come off first.

Ask each new tester which email address their Claude account uses, and enter that one. Capitalization is forgiven, so `Name@example.com` matches `name@example.com`. Everything else must be identical. An entry of `name+test@example.com` won't admit the account registered as `name@example.com`, since the two count as different addresses. Click **Add**, then **Save changes**.

If a tester reports a message that the app is in testing, their account isn't on the list. Should they return to our app from that message, what we receive is `access_denied`, so compare the address on the list with their account's address before debugging the sign-in code.

Freeing a slot is not the same as cutting someone off. Tokens that our app holds for a removed person might go on working until they expire, so don't tell anyone that removal takes effect instantly.

There's also a proposal to add Linked billing to this app. If it goes ahead, testing and publishing follow the Linked billing procedure instead, and the Sign in with Claude sign-in rules still apply alongside it.